**Adaptive thinking: reading and streaming the reasoning**

Adaptive thinking is a form of Claude's thinking on the Claude API, and the reasoning that it produces is available to the developer in two ways. The application can read the reasoning through thinking blocks, and it can also stream it. Both are covered in Anthropic's cookbook entry "Work with thinking blocks," together with a third topic, counting the tokens that the reasoning takes.